`mem.content` holds the text of a memory once it has been fetched with `client.beta.memory_stores.memories.retrieve` in the Claude API Python SDK. A memory is a single text file in a Claude Managed Agents memory store, a public-beta feature that persists content across sessions. The call looks the memory up by ID and takes the store as `memory_store_id`.

```python
mem = client.beta.memory_stores.memories.retrieve(memory_id, memory_store_id=store.id)
print(mem.content)
```